Three versions of Claude's sandbox for running code are current on the Claude API. The first supports Bash commands and file operations and is called `code_execution_20250825`. The second adds REPL state persistence and programmatic tool calling from within the sandbox, under the name `code_execution_20260120`; those two additions aren't available on Claude Haiku 4.5. The third builds on the second and is the latest version of the code execution tool. A request selects it by putting `code_execution_20260521` in the tool's `type` field.